**Who actually decides if `temperature` is allowed: the SDK, the API or the model?**

I keep getting conflicting answers and want a mental model before I touch our Python code.

**Answer:** Three layers are involved, and the lower two don't depend on the first. The `anthropic` Python SDK 1.x removed `temperature`, `top_p` and `top_k` from its method signatures, which says nothing about what the Claude API accepts. Next comes the API version: `2026-10-21` rejects all three on every model, while `2023-06-01` still has them. Under `2023-06-01`, the model decides. Claude Sonnet 4.6 accepts them, for example, while Opus 4.7 and later return a 400 for any request carrying one. SDK 1.x sends `2023-06-01` and 2.x sends `2026-10-21`, so check which version your code sends before looking at the model.